**The multi-turn tool loop in MCP sampling**

The multi-turn tool loop is what a Model Context Protocol (MCP) server typically runs once the client's LLM has requested tool uses during sampling (LLM generation obtained through the client). It has four steps:

1. Execute the requested tool uses.
2. Send a new sampling request with the tool results appended.
3. Receive the LLM's response, which might contain new tool uses.
4. Repeat as many times as needed.

The client must have declared `sampling.tools`. As of protocol version `2026-07-28`, sampling is deprecated and new implementations SHOULD NOT adopt it.